Running five attempts of the same task at once raised the measured value of caching from 1.7 to 1.9 in an Anthropic test. Each number is a ratio of uncached to cached token cost for Claude Haiku 5.5's run on October 7, 2026: the lower one prices each session in isolation, and the higher one uses the counts that were actually recorded. The difference arose because concurrent Claude Managed Agents sessions on one task read prompt cache entries that their neighbors had written.